**Q: I'm new to this. A support ticket agent that compacts at just 5,000 tokens sounds like it would forget everything. Why would that work?**

It works because tickets are independent of one another. In the Claude Cookbook example of November 24, 2025, built on the Anthropic Python SDK's `tool_runner` with `context_token_threshold` set to 5000 in `compaction_control`, each ticket generated substantial tool results, such as knowledge base searches. Once Ticket A is resolved, its detailed searches are not needed for Ticket B. Compaction replaces the history with a summary that still records ticket IDs, categories, priorities, teams and progress. The 5k figure was a demonstration value, and a threshold set too low can be triggered by the summary itself. For Opus 4.6, server-side compaction is recommended.